**Estimating load from a partial rollout**

A developer at a locksmith franchise wants to size the company's prompt-checking server from the traffic seen in a small trial. The trial uses Inference hooks on Claude Enterprise, which send prompts to an AI security server for allow or deny verdicts, with **Inspect** set to **Only selected roles**. That mode omits several kinds of traffic:

* Requests with no member behind them aren't inspected. Requests made with API keys and Claude Tag conversations in Slack are examples.
* A custom role whose **Capability access** is **All capabilities** or **All generally available** isn't included automatically. Select it like any other role.
* If no member set to **Custom roles** is assigned a selected role, no member is inspected.

Check the role selector under **Inspect** and the members' settings before trusting the trial's request counts.